Marcus maintains a recipe app with two Claude workloads: a chat helper that answers cooks as they type, and a quality test suite that runs every night. He would like the half-price option for both.

Only the test suite belongs on the Batch API, the Claude API feature that processes requests asynchronously and bills every token at 50% off. It suits work that is not time-sensitive, such as nightly evals (automated tests of output quality) or data exploration.

Batches usually complete well inside the 24-hour window. That window is an expiry, though, not an SLA (a guaranteed service time). Anything user-facing or deadline-bound should stay on the synchronous path. Marcus keeps the chat helper on ordinary `client.messages.create` calls in the Anthropic Python SDK and submits the nightly tests with `client.messages.batches.create`.